# Predict the outcome: an operator swap on Monday morning

An admin replaces service account A with service account B as the operator of a Linked billing app. Linked billing is a beta Claude API feature where customers pay for a product's Claude usage through their own Claude organization, and the operator is the one account allowed to bill them. Predict each result, then read the answer.

**A worker still authenticates as A.** Its requests stop billing customers shortly after the change. The back end must authenticate as B, and B must be a member of the app's default workspace.

**A request uses a customer access token obtained on Sunday.** It stops billing shortly after the change as well.

**A request authenticates as B and names a linked customer's user profile.** It can bill. The exception is an app with operator-only authentication turned off, where only customers' own access tokens can bill.

**The back end refreshes a token that worked until now.** `auth.claude.com` refuses with `unauthorized_client`, and it does so for every refresh of a working token.

**The back end refreshes a token that was revoked last week.** The answer is `invalid_grant`, which is what a revoked or expired token gets after a change. Had A been archived instead, such a token could receive either `invalid_grant` or `unauthorized_client`, while working tokens would still get `unauthorized_client`.

**The product has 40 linked customers, and it uses the tokens of 6.** Those 6 must link again. The remaining 34, billed only as the operator service account, need nothing more once the back end authenticates as B.